**Q: Odd thing: a `.claude/settings.local.json` file appeared in my project and I never made it. Does Claude Code create settings files on its own?**

It does, for the two personal files. Claude Code writes `.claude/settings.local.json`, the project local file that applies only to you in that project, when you give a standing approval on a permission prompt. Choosing "Yes, and don't ask again" for a Bash command is one such approval.

The user file, `~/.claude/settings.json`, which applies to you in every project on the machine, gets written when you save a user setting such as the theme.

You can also create either file yourself. If you create the project local file by hand, add it to `.gitignore`, since Claude Code excludes it from git only when it first writes the file.